Samir has written a small service that sends new customer orders to Claude for categorizing. He must decide how the service learns about new orders: by asking the shop system every minute, or by having the shop system notify it.

These are the two main integration approaches recorded in the evaluation set of the Claude Cookbook's Retrieval Augmented Generation guide (July 2, 2024). The push-based approach uses webhooks, meaning the external system calls Samir's service when something happens. It is more scalable, but it exposes a public endpoint, which has security implications. With the pull-based approach, his service checks the external system itself. Pull is easier to implement but less efficient, because it makes unnecessary system calls.

For a quick first version, Samir can choose pull. If he expects order volume to grow, push fits better, provided he addresses the security of the public endpoint.